Creating a task, updating a status or adding a note to a Notion database can be done directly from chat, according to a listing in the Claude marketplace. The stated purpose of these three actions is to keep projects moving. They make up one of the four key features of the Notion connector, the integration that joins a Notion workspace to Claude.